To see the road trip planner code as it last stood in anthropics/claude-cookbooks, before this Claude Managed Agents example moved to anthropics/claude-quickstarts, a developer can browse the cookbooks repository at one specific commit. The folder to open there is `managed_agents/roadtrip_planner`. The commit's full hash is `a97b9a2dc300635f0c26b5e05d0b54bbe0279ee5`, and its short form is `a97b9a2`.